**Worked Example: Matching Questions About a Flow to Celigo Connector Tools**

An operations analyst has added the Celigo connector from the Claude marketplace, where it is listed for building and managing automations across hundreds of apps. Celigo says the connector works through natural language commands across a user's business applications, with no compromise on security or governance. The analyst therefore writes questions in plain words. This example pairs each question with the connector tool whose name matches it.

The analyst begins with "Which flows do we have?" The matching tool is `list_flows`. A follow-up about the runs of those flows corresponds to `list_flow_runs`, and a question about the jobs in progress corresponds to `list_current_jobs`.

Suppose something has gone wrong. "Show me the errors" points to `list_flow_errors`, while a request for the retry data of an error points to `get_flow_error_retry_data`. For logs of execution there is `list_execution_logs`. If the analyst decides that a run should be stopped, the relevant tool is `cancel_flow_run`.

Some questions concern the surrounding resources rather than the flow itself. A question about connections matches `list_connections`, one about APIs matches `list_apis`, and one about exports matches `list_exports`. Environments and file definitions have `list_environments` and `list_file_definitions`. Should the analyst ask about AI agents or guardrails, the tools are `list_ai_agents` and `list_guardrails`. A request to see audit log entries matches `list_audit_log_entries`.